**After upgrading self-hosted Claude Managed Agents to 0.20.0, a few of our reads under `/cma-server/` return 400. Should I set some new beta header globally on the client?**

You do need another beta value, but don't put it in your client's defaults. Add `self-hosted-2026-12-01` to the `anthropic-beta` header on each request to these four routes under `/cma-server/`:

* `sessions/{id}/sandbox`
* `sessions/{id}/egress`
* `environments/{id}/sandbox_options`
* `admin/model_requests/{message_id}`

On 0.20.0, a read of any of them without that value fails with `400`. Timing depends on where a deployment starts from: one that runs 0.17.0 or an earlier release should add the value only once the upgrade is done.